Late on a Friday, Aisha runs her TypeScript project's test suite and gets an error. She suspects a `@ts-ignore` comment that a colleague left in `user.ts`, but she would like to see the options before anything in the file changes. The bug-fixing workflow in Claude Code separates those stages into three steps. She begins by sharing the error:

```text
I'm seeing an error when I run npm test
```

Then she asks Claude Code for fix recommendations:

```text
suggest a few ways to fix the @ts-ignore in user.ts
```

After reading the suggestions and picking one, she has Claude apply that fix:

```text
update user.ts to add the null check you suggested
```